**What a tunnel to the MCP Inspector exposes**

Only two things answer a request that arrives under a tunnel's hostname when the MCP Inspector runs with `--web` and default settings: the webhook receiver for MCP Events and `/healthz`. That holds even though the tunnel passes the entire UI port through. The dev-server flag `--dev` should stay off while a tunnel is up. The page and its API token become available to anyone with the URL if the tunnel's hostname is listed in `ALLOWED_ORIGINS` or `MCP_INSPECTOR_ALLOWED_HOSTS`.